**Q: How does a Linux bot send its own generated audio or video into a Zoom Video SDK session, and can I attach that after it has joined?**

It uses virtual devices, and these have to be set before you join the session, not afterward. The Zoom plugin's Video SDK for Linux guide, in anthropics/knowledge-work-plugins, lists four interfaces. `IZoomVideoSDKVirtualAudioMic` sends custom audio. `IZoomVideoSDKVirtualAudioSpeaker` works in the other direction and receives audio, which serves headless setups. `IZoomVideoSDKVideoSource` sends custom video, and `IZoomVideoSDKShareSource` sends custom share content. In this snippet, `VirtualMic` and `VirtualVideo` stand for your own implementations, placed on the session context ahead of the join call:

```cpp
session_context.virtualAudioMic = new VirtualMic();
session_context.externalVideoSource = new VirtualVideo();
video_sdk_obj->joinSession(session_context);
```